# Questions about unexpected labels in `claude plugin eval` output

These answers cover messages and fields that Claude Code plugin authors meet after running an eval suite.

**I asked Claude to run my suite, and the `Report:` line says `kept local`. Why?**
Runs launched by a Claude Code session don't publish their HTML report. To publish it, include `--publish-report` in that command.

**The command printed `Published: <url>`. What was published?**
It is the HTML report, as a private artifact. Claude Code does this when you are signed in with a claude.ai subscription and your account has artifacts available. Use `--no-publish` to keep the report on your machine only.

**I see no `Published:` line at all. Did something break?**
The line can be absent in normal use, with API-key authentication for example. In that case the local `report.html` file is your report.

**What does a `plugin-fired indicator` badge on a grader mean?**
That grader has no effect on the score. `tool_used: Skill` is one example of a grader that carries the badge in the HTML report.

**A run in my JSON has `pluginHookApprovals`. What is it?**
A mod in a plugin can allow a call that goes beyond what the run's own permission check permits. When a run recorded such calls, `cases[].arms.with[].pluginHookApprovals` appears. Under `approved` you find the tool name for each of those calls that ran, and under `refused` the tool name for each one the run recorded as refused. The field requires Claude Code v2.1.327 or later.